Jane Street's researchers supervise teams of AI agents, according to Anthropic's case study on the trading firm. Those agents analyze code, monitor training runs and process results. The case study adds that experiments that once needed constant supervision now run on their own over a weekend, and it presents higher research throughput as the payoff of the firm's adoption of Claude.